**An audit of our Claude Platform workspaces found `user_profile_id` pointing at a user profile we deleted. Did the delete fail, and how do I blank that field?**

Seeing the ID there doesn't mean the delete failed. A user profile that's attached to workspaces can only be deleted after those workspaces are archived, and each archived workspace goes on showing the deleted `uprof_` ID in its `user_profile_id` field afterward. You can't clear that value. To check whether the profile is really gone, call `GET /v1/user_profiles/{id}`: the user profile endpoints return `404` for a deleted ID. Adjust the audit script so that an archived workspace referencing a deleted profile counts as expected.